Bar Prep Coach, IRAC Grader and Exam Forecaster are the exam-preparation agents in the `law-student` plugin of Anthropic's Claude for Legal repository. Bar Prep Coach provides jurisdiction-aware MBE (Multistate Bar Examination) and essay practice targeted at weak subjects. IRAC Grader grades an IRAC essay (issue, rule, analysis, conclusion) on structure, issue-spotting, rules and analysis. Exam Forecaster analyzes past exams from the same professor and forecasts likely emphases.

```
/law-student:bar-prep-questions
/law-student:irac-practice
/law-student:exam-forecast
```